**`report.valid` is the result to test**

`valid` on the report from `validate_repository` or `validate_archive` (Plugins API, Claude Enterprise) says whether plugin marketplace content passed. The HTTP status does not say that, because problems with the content are delivered inside the report. Even a repository or archive that cannot be read at all produces a successful request with `valid: false`. Python code therefore branches on the field:

```python
import anthropic

client = anthropic.Anthropic()

report = client.organization.plugin_marketplaces.validate_repository(
    repository_url="https://github.com/example-org/claude-plugins",
)

if not report.valid:
    raise SystemExit("marketplace content failed validation")
```